**Where to click to start an in-depth investigation in Claude**

To have Claude investigate a question through several searches that build on each other, look at the bottom left of the chat interface for the "+" button. Clicking it and then choosing "Research" makes a blue indicator show up along the bottom of the chat window, which signals that Research is now enabled. These steps apply to Pro, Max, Team, and Enterprise users on web, desktop, or mobile, who must also have web search on.